**Q: `409 domain_already_exists` from the Claude Tag API. Do I have duplicates to clean up now?**

You don't. That response means the Bundle already holds the domain entry you tried to add, and the API declined to create a second copy. Credentials behave the same way: adding one that the Bundle already has returns `409` with `credential_already_exists`, and no duplicate appears.

Both cases count as safe repeats in the Claude Tag API, the beta API through which Claude Enterprise organizations manage Claude Tag in Slack. If your goal was simply to have the entry on the Bundle, that goal is met. Look at the error code before deciding what a `409` means, because the same status can also signal a conflict with another caller's change made while your request was running.